The IT administrator at a community college suspects that some faculty run Zoom sessions constantly while others never start one. Before planning a training day, she wants to see which people are hosting and which are not.

The report that matches her question is Zoom's Active/Inactive Host Report. The partner-built Zoom plugin for Claude, in the GitHub repository anthropics/knowledge-work-plugins, lists it in the Reports reference of its rest-api skill. According to that reference, it is retrieved from the Zoom REST API with:

```bash
GET /report/users
```

The path ends in `users` even though the report's name speaks of hosts, so an administrator scanning for the word "host" in the endpoint would miss it. Unlike the meeting and webinar reports in the same reference, this path contains no meeting or webinar identifier.